**Strange bug: a 400 on a Claude Fable 5.1 turn where we changed nothing at all. The previous turn ran on our older fallback model and went through fine. What broke?**

Look at the fallback turn, which probably edited earlier content. An older model that can't read Claude Fable 5.1's `thinking` blocks has them dropped before the Claude API's prefix check (the test that the conversation ahead of a block is unchanged) can examine them, so the edit passed unreported. It stayed in your history, though. Once the conversation returns to Claude Fable 5.1, the blocks are readable again and the edit appears as an ordinary prefix break. With `prefix_mismatch_behavior` set to `"error"`, that is the 400 you saw. In `"drop_block"` mode you would see a `prefix_binding_mismatch` drop instead.